**Retrieving an organization's Claude Academy enrollments**

To get a list of the Academy Enrollments held by people in an organization, where each enrollment reflects a member's progress in a Claude Academy course, a developer sends this request to the Claude API:

```
GET /v1/organizations/academy/enrollments
```

The operation behind that path is named List Academy Enrollments. Its documentation appears under the beta organization part of the Claude API reference, on the page titled Academy at `https://platform.claude.com/docs/en/api/beta/organization/academy`.